Out of habit, a developer at a theater-ticketing vendor keeps `ANTHROPIC_API_KEY` exported in her shell, currently set to a Console Admin API key. Today she needs to tell Anthropic about a new storage bucket and encryption key on Google Cloud.

Those Admin API calls belong to Enterprise Frontier Safeguards (EFS) setup for platforms serving Claude from Google Cloud; EFS is a beta, which Google Cloud calls Preview. A Console Admin API key can't save buckets or keys. She needs the Organization Admin role and an admin sign-in through the `ant` CLI. She clears the key variable, logs in, and exports the resulting access token:

```bash
unset ANTHROPIC_API_KEY
ant auth login --profile admin --admin
export ANTHROPIC_AUTH_TOKEN=$(ant auth print-credentials \
  --profile admin --access-token)
```

The token is short-lived. When a later call returns a 401 error, she runs the `export` command again to get a fresh one.